**Same project, two rows: one `claude_proj_`, one `chan_`. Bug?**

No, that's the result of a project upgrade. A classic project bundles chats and has an ID starting with `claude_proj_`. Upgrading it creates a project with its own `chan_` ID, and the classic project keeps its original ID. The Usage and Cost Analytics API on Claude Platform, in its beta reports by project (header `analytics-usage-cost-2026-08-24`), can therefore list the project under both IDs.

When you filter usage or cost for an upgraded project, add an entry for each ID:

```
claude_project_ids[]=claude_proj_...&claude_project_ids[]=chan_...
```

In cURL, pass the `-g` option so that the brackets are sent as written.